The Bundle object in the Claude Tag API has the type name `beta_claude_tag_bundle` and belongs to the resource `beta/organization/claude_tag/bundles`. It stores three things about a Bundle: the name, the description, and the instructions. The access that the Bundle grants is not part of this object, so reading it doesn't show that access. The Claude Tag API is in beta and is available to Claude Enterprise organizations only.